`client.beta.environments.work.poller()` supplies work items to a Python orchestrator that launches one container per self-hosted Claude Managed Agents session. It takes `environment_id` and `environment_key`, plus the options `drain`, `block_ms`, `reclaim_older_than_ms` and `auto_stop`. With an `AsyncAnthropic` client:

```python
async for work in client.beta.environments.work.poller(
    environment_id=environment_id,
    environment_key=environment_key,
    drain=True,
    block_ms=None,
    reclaim_older_than_ms=2000,
    auto_stop=False,
):
    ...  # start a fresh container for this item
```

The environment key belongs to the orchestrator's poller. Do not forward it into the containers, because it gives access to every session in the environment.